The head of engineering at a game studio wants to know whether the GitHub connector gets used mostly by programmers in their coding tool or by producers in chat. Get Connector Usage, an analytics endpoint in the Claude API for organizations on a Claude Enterprise plan, splits each connector's row by product. His API key needs the `read:analytics` scope.

```
GET /v1/organizations/analytics/connectors?date=2026-07-14&filter[]=connector_name:github
```

In the returned row, `chat_metrics.distinct_conversation_connector_used_count` counts the distinct Claude.ai conversations that used the connector. Both `claude_code_metrics` and `cowork_metrics` carry `distinct_session_connector_used_count`, the number of distinct Claude Code sessions and Cowork sessions respectively. If he switches to date-range mode, sending `starting_date` instead of `date`, these counts become approximate, with typical error under 2%. They are null on aggregated rows where a distinct count cannot be computed, so his script has to accept null.